**Sandboxing and approval are separate controls in Claude Desktop Code sessions**

Claude Desktop limits the shell commands that Claude runs in Code sessions with two sandboxes. The `allowedEgressHosts` key produces a network sandbox, and the `allowedWorkspaceFolders` key produces a filesystem sandbox. Both apply on macOS, and on Linux devices and Linux SSH hosts that have the `bubblewrap` and `socat` packages. On Windows devices, Claude Code doesn't sandbox shell commands.

A sandbox restricts what a command can reach once it runs. Whether the user is asked before the command runs is a different question, and Claude Code's regular permission flow answers it. In **Manual** mode and in **Accept edits** mode, sandboxed shell commands still pass through that flow, so many of them stop and wait for the user's approval.

The link between the two controls is a Claude Code setting named `sandbox.autoAllowBashIfSandboxed`. It is off by default. Placing a command inside the sandbox therefore does not, on its own, exempt it from approval in Manual or Accept edits mode. A developer on a Mac whose administrator has configured both sandboxes can expect approval prompts for many shell commands in those modes.

Setting `sandbox.autoAllowBashIfSandboxed` to `true` changes this: most sandboxed commands then run without asking. The word "most" matters. Some sandboxed commands can still ask for approval with the setting on, so it reduces prompts without guaranteeing a session that has none.